Untranslated and translated live transcription messages reach a Zoom Windows Meeting SDK application through separate callbacks, although both deliver the same argument type, a pointer to `ILiveTranscriptionMessageInfo` named `messageInfo`. For the original wording, before any translation, the application overrides `onOriginalLanguageMsgReceived`. For a translated transcription message, it overrides `onLiveTranscriptionMsgInfoReceived`. Both belong to the `IClosedCaptionControllerEvent` interface, as shown in the captions guide of the Zoom plugin in Anthropic's knowledge-work-plugins repository.